Shadow mode in Inference hooks observes the allow and deny verdicts that a Claude Enterprise organization's AI security server returns on live traffic, and it doesn't act on them. The organization can therefore begin with nobody blocked on day one. A separate rollout control, the rollout percentage, limits how much traffic is examined: only the chosen fraction of requests is inspected.